A DevOps engineer is about to cap Claude Code at version 2.1.345 for a team that installed it natively or through npm. His fear is that an overnight background update will push everyone past the cap, and that nobody will be able to start Claude Code in the morning.

On native and npm installs, the `requiredMaximumVersion` managed setting handles this. Besides blocking startup on newer versions, it causes background auto-updates and `claude update` to skip versions above the ceiling. He deploys it in `managed-settings.json`:

```json
{
  "requiredMaximumVersion": "2.1.345"
}
```

The key requires Claude Code v2.1.163 or later and is ignored without a warning outside managed settings. The Claude desktop app needs separate attention: when it updates, its own copy of Claude Code can be newer than the ceiling, and local sessions in the Code tab then don't start.